**After the web-artifacts-builder setup script runs, the shadcn/ui components are already installed, correct? I'd rather not add them by hand.**

Correct. In Anthropic's web-artifacts-builder skill (anthropics/skills repository), `scripts/init-artifact.sh` creates a fully configured project for building a claude.ai artifact, and it comes with 40+ shadcn/ui components pre-installed. All Radix UI dependencies are included as well. The rest of the setup consists of React and TypeScript via Vite, Tailwind CSS 3.4.1 with the shadcn/ui theming system, path aliases configured for `@/`, and Parcel configured for bundling through a `.parcelrc` file. The next step in the skill's workflow is to edit the generated files to build the artifact.